**I teach a housing clinic and worry about students outsourcing their thinking. What does the memo skill deliberately leave undone?**

The memo skill in Anthropic's claude-for-legal legal-clinic plugin names four things it does not do. It does not write the analysis: it scaffolds the IRAC (Issue, Rule, Application, Conclusion) and flags gaps, and the student reasons through the application. It does not provide verified rules, since every rule statement stays unverified until the student researches it. It does not reach conclusions, and the C in IRAC is blank on purpose. Nor does it replace the conversation with the professor. The Open Questions / Strategic section is the agenda for that conversation, not a substitute for it.